**Tool confirmations for run threads: what the status code means**

A tool confirmation approves or denies a call that waits on the client. In Claude Managed Agents (beta), a confirmation for a dynamic workflow run's thread returns 200 even when it comes too late, so the status code doesn't establish that the tool ran. The waiting call is void once the run finishes with that thread or ends. From then on the server records no result for it, and it can reject a later tool result with a 400. An interrupt is different: the call might still be waiting on the client afterward.